**How is a subagent supposed to say "I'm finished" in the orchestration mode example Anthropic publishes for the Claude API? Some magic phrase?**

No phrase is involved. The intended finishing move is a call to the `report_findings` tool, and that tool's description in the Python code spells out the rule:

```python
"description": (
    "Report the final findings for your subtask. Call this exactly once, when you are "
    "done investigating; it ends your task."
),
```

The call is terminal. It comes after all the investigation, it happens a single time, and the subagent's task is over once it's made. The example gives subagents this tool so that their results arrive as structured JSON instead of prose, which means one call both closes the subtask and delivers its output.